A request that lists Managed Agents (beta) deployments through the Claude API's `GET /v1/deployments` can carry a version, a set of beta names and a workspace ID as headers, and each one is optional. The version travels as a string in `anthropic-version`. Beta names, such as `managed-agents-2026-04-01`, form an array in `anthropic-beta`. The workspace ID is a string sent in `anthropic-workspace-id`.

```bash
curl https://api.anthropic.com/v1/deployments \
    -H 'anthropic-version: 2026-10-21' \
    -H 'anthropic-beta: managed-agents-2026-04-01' \
    -H "Authorization: Bearer $ANTHROPIC_API_KEY"
```